A finance director asks Kwame, who runs the Claude program at a shipping company, when the launch project can be called normal operations. Claude Academy's rollout playbook calls that point steady state, reached in Phase 3 (Scale and Monitor), and identifies it by three signs.

Every major department has an owned plugin, a package of skills and connectors, and an active champion, the enthusiastic adopter who drives use among peers. New skills, the instructions that tell Claude how to do specific tasks, enter the library faster from champions than from the program team. Quarterly ROI reporting is running and rests on business value, not only on time saved.

Kwame's central team still writes most new skills, so he reports that the company is not in steady state yet.